Whether reading a claude.ai artifact link triggers a prompt depends on the session's network access: access off means one prompt for each artifact, and access on means no artifact prompt. Where the answer must come from the user alone, an auto-mode yes stopped being accepted. These questions match those of the Artifact tool's read, and Claude Code 2.1.286 applied them to WebFetch.